A `SessionEnd` hook on the Claude Code self-hosted runner has a time limit, and version 2.1.333 (November 30, 2026) changed what happens when the hook passes it. On some Linux hosts, the overrun began to also end any background programs that the hook had started. There are two ways to avoid this: make the hook finish in time, or use the post-session hook.